A QA engineer opens `/help` in Claude Code and sees that the entry for his saved prompt shows only the opening line of the prompt, which tells his teammates little about its purpose.

This is the default behavior of the `description` frontmatter field. Frontmatter is the YAML block between `---` lines at the top of a slash command's Markdown file. The `description` field is a string that gives the brief description shown in `/help`, and it defaults to the first line of the command prompt. Setting it replaces that default:

```yaml
---
description: Review pull request for code quality
---
```

The command-development skill in Anthropic's plugin-dev plugin recommends a clear, actionable description under 60 characters. The example above starts with a verb, names the task and stays within that length.